**AWS shop here: one Managed Agents option or two?**

*Is "Claude Platform on AWS" just another name for Bedrock? Trying to work out where Claude Managed Agents runs and what header it needs.*

They are listed as separate platforms, and both offer Managed Agents. There are four in total, each with beta status:

- Claude API
- Amazon Bedrock
- Claude Platform on AWS
- Claude Models on Google Cloud (Anthropic managed)

The beta header for Managed Agents is:

```
managed-agents-2026-04-01
```

None of the four platforms is marked generally available for this feature.